# Porting a raw-schema request among the Claude PHP, Ruby and Rust SDKs

With structured outputs, Claude's response follows a JSON schema placed in the request's `output_config.format`. Teams that move such a request between languages meet three differences: how the format is wrapped, whether `json_schema` is spelled out, and how the model is named.

Ruby uses nothing but hashes in `client.messages.create`, and its format hash states `type: "json_schema"` next to the schema:

```ruby
output_config: {
  format: {
    type: "json_schema",
    schema: {
      type: "object",
      properties: { name: { type: "string" } },
      required: ["name"],
      additionalProperties: false
    }
  }
}
```

PHP nests two `with()` calls in a named argument of `$client->messages->create()`. `JSONOutputFormat::with()` receives only the schema, as an associative array:

```php
outputConfig: OutputConfig::with(format: JSONOutputFormat::with(schema: [
    'type' => 'object',
    'properties' => ['name' => ['type' => 'string']],
    'required' => ['name'],
    'additionalProperties' => false,
])),
```

Rust likewise hands over the schema alone. It is written with the `serde_json` macro `json!`, passed to `JsonOutputFormat::new()`, and added to `MessageCreateParams::builder()` through `.output_config(OutputConfig::new().format(format))`:

```rust
let format = JsonOutputFormat::new(json!({
    "type": "object",
    "properties": { "name": { "type": "string" } },
    "required": ["name"],
    "additionalProperties": false,
}));
```

The inner `"object"` type belongs to the schema and appears in all three languages. The outer `"json_schema"` type belongs to the format, so only the Ruby version writes it by hand.

| SDK | Claude Opus 5.6 is written as | Format type written explicitly |
|---|---|---|
| Ruby | `Anthropic::Model::CLAUDE_OPUS_5_6` | Yes |
| Rust | `Model::ClaudeOpus5_6` | No |
| PHP | `'claude-opus-5-6'` | No |

Capitalization also differs: the class is `JSONOutputFormat` in PHP and `JsonOutputFormat` in Rust.